Four platforms charge the same 10% premium for running Claude inference only in the United States, but they don't all switch it on the same way. On Claude in Microsoft Foundry, the 1.1x multiplier follows the deployment: it applies to Azure-hosted deployments of the US Data Zone Standard type. For Claude Platform on AWS, Claude Models on Google Cloud (Anthropic managed) and the first-party Claude API, it applies to Claude 4.6 and later models when inference runs with `inference_geo: "us"`.